**I come from request-and-response APIs where nothing sticks around after the call returns. I've now run a few dozen test sessions with Claude Managed Agents. Are those conversations gone, or do I have cleanup to do?**

They're still there unless you removed them. A session in Claude Managed Agents (beta) is a stateful resource, and its transcript persists until you delete it. Finishing the work doesn't clear it, so your test transcripts stay until you take that step, and it's worth making deletion part of your routine for sessions you no longer need. The same data handling terms say that Managed Agents isn't eligible for zero data retention (ZDR), apart from self-hosted Managed Agents under Legacy ZDR.